While mapping which scheduled jobs talk to outside services, a parking-app engineer reaches the nightly one that keeps a certificate fresh for the garage-occupancy server Claude queries. She assumes it calls Anthropic and needs extra credentials.

Neither is true. The job is the `-cert-renew` CronJob from the Anthropic Helm chart for MCP tunnels on Claude Platform (research preview), and it exists only when the tunnel is installed with programmatic access. During installation, the chart's setup component generated a certificate authority (CA), registered it with Anthropic and saved it in a Kubernetes Secret. At renewal time the job uses that stored CA to sign a new server certificate inside the cluster, without a single API call.

Its only requirement is the Kubernetes RBAC that the chart already grants. On her map, the job has no API dependency, though her team remains responsible for confirming that renewals complete.